**Q: Since video and audio hang off the media stream in the Zoom Video SDK for Web, I figured chat and recording do too. Do I get them from `stream`?**

No, they come from the main client, the object returned by `ZoomVideo.createClient()`. Chat, recording, transcription and the command channel each have a feature client, a separate object that you get through its own getter on `client`:

```javascript
const chatClient = client.getChatClient();
const recordingClient = client.getRecordingClient();
const transcriptionClient = client.getLiveTranscriptionClient();
const commandClient = client.getCommandClient();
```

`getChatClient()` is for chat, `getRecordingClient()` for recording, `getLiveTranscriptionClient()` for transcription and `getCommandClient()` for the command channel. You then call the feature's methods on the returned object, for example `await chatClient.send('Hello!')`.